An expense in a mock team expense API can be approved, pending or rejected, yet only those with `status='approved'` count toward budget limits. The departments that can be queried are limited to engineering, sales and marketing, and expenses fall into categories such as 'travel', 'lodging' and 'meals'. All of these allowed values and rules are written into the `description` text of the tool definitions sent to the Claude API. That practice appears in the Claude Cookbook's Programmatic Tool Calling (PTC) tutorial, published November 24, 2025.